A retailer's marketing and merchandising teams have separate workspaces in one Slack Enterprise Grid and share a launch channel, which includes a guest copywriter. No other company is connected. Alicia, the administrator, wants Claude to look up product data there through the company's gateway.

The gateway is a federated connection in Claude Tag, supplied through the bundle that holds it. Her **How should Claude work in channels with guests** setting is **Full access**. For a channel shared across Enterprise Grid workspaces but not with another company, with a guest under **Full access**, the bundle must be attached to the **Slack** page. Alicia should tell Claude about the connection in that page's custom instructions.

Attaching the bundle to the **Slack** page also applies it in other channels, and Claude can use the connection for anyone it answers, including the copywriter. Under **Channel only**, federated connections wouldn't work in this channel.